A user asking a BigQuery skill about sales metrics has no need for material on revenue, API usage or campaigns. If the skill's references are divided into finance.md, sales.md, product.md and marketing.md, only sales.md has to be read. The same idea works for variants: a cloud-deploy skill with aws.md, gcp.md and azure.md reads just aws.md when the user chooses AWS. Dividing files this way keeps irrelevant context from loading. The skill-creator skill in the anthropics/financial-services repository names the approach "Domain-specific organization," Pattern 2 of progressive disclosure, its system of loading skill content in stages.